**Quick sanity check before I design this: is anything off-limits when `thinking` and `tools` appear together?**

The combination is allowed on the Claude API, and it lets Claude reason through tool selection and through the results that come back. Plan for two limitations.

First, `tool_choice`, the parameter that governs whether Claude must use a tool, is restricted. Manual extended thinking (`thinking: {"type": "enabled"}`) supports only `{"type": "auto"}` and `{"type": "none"}`. Adaptive thinking accepts forced tool use, except on the models that Anthropic lists under "Forcing tool use," and a forced call skips thinking.

Second, during tool use you must pass back the `thinking` blocks from the last assistant message. Sending the response's whole `content` array back with the tool result preserves them.